**Q: I like to keep my `#include` lines alphabetical. Order shouldn't matter when I pull in the Zoom Meeting SDK headers on Windows, should it?**

It does matter. The `zoom-meeting-sdk-windows` skill from the partner-built Zoom plugin in Anthropic's knowledge-work-plugins repository calls include order "CRITICAL" for the Zoom Meeting SDK for Windows. `<windows.h>` must be first and `<cstdint>` must be second, which is the reverse of alphabetical order:

```cpp
#include <windows.h>  // FIRST
#include <cstdint>    // SECOND
// then the SDK headers, in their specific order
```

The SDK headers that follow also have a specific order of their own. The skill's Build Errors Guide (`troubleshooting/build-errors.md`) provides the required include order.